For cyber defense work, security teams in the U.S. public sector gained a new option as of November 30, 2026. On that date Anthropic said such teams could apply to use a model through Amazon Bedrock in AWS GovCloud (US). The model that Anthropic announced as available there was Claude Mythos 5.2, and working with it began with an application.